**My understanding is that Claude's organization API lets me add a user to an RBAC Group, but not if the group came from our identity provider. Have I got that right?**

That is correct. Adding a User to an RBAC Group is a POST request to the group's `members` path in the Claude platform's organization API:

```
POST /v1/organizations/rbac_groups/{rbac_group_id}/members
```

Groups provisioned by an identity provider have the source type `"scim"`, and their membership cannot be modified via the API. The call therefore cannot add anyone to a `"scim"` group. Groups created through the API have a different source type, `"direct"`.